**Token usage broken down by iteration**

To see token usage one sampling iteration at a time, a developer using the Claude beta Messages API reads `usage.iterations`. Every item in that array has separate input and output token counts along with cache statistics, and its `type` tells the kinds apart. An item can be a `BetaMessageIterationUsage`, a `BetaCompactionIterationUsage`, a `BetaAdvisorMessageIterationUsage` (usage for an advisor sub-inference iteration) or a `BetaFallbackMessageIterationUsage`. The array as a whole has the type name `BetaIterationsUsage`.